# Decision Guide: Is the mcp-tunnels Plugin the Right Starting Point?

Anthropic's mcp-tunnels plugin, in the anthropics/claude-plugins-official repository, links Claude to an MCP server on a private network through an Anthropic MCP tunnel. The link is outbound-only, so the origin opens no inbound ports, is not publicly exposed and needs no IP allowlisting. Three questions decide whether the plugin fits.

**Is the goal local testing on one host?** If so, the plugin fits. Its command `/create-docker-mcp-tunnel [deployment-dir]` drives the MCP tunnels quickstart end to end on the user's machine, using Docker Compose with manually supplied credentials, which the README describes as the shortest path for local testing. The directory argument is optional:

```
/create-docker-mcp-tunnel
/create-docker-mcp-tunnel ~/work/my-tunnel
```

**Does the deployment need more than that?** The plugin targets only the manual-credentials, single-host, local-testing path. Its README sends readers to the official guides "Deploy with Docker Compose" and "Deploy with Helm" for any of these:

- a hardened single-host deployment (non-root, read-only rootfs, dropped capabilities)
- a Kubernetes deployment
- programmatic access via Workload Identity Federation

**Are the requirements met?** The plugin needs all of the following:

- Docker and Docker Compose
- OpenSSL 1.1.1 or newer
- a Claude Console role that can manage MCP tunnels
- outbound access to `api.anthropic.com:443` and to the tunnel edge on port 7844 TCP/UDP

The network requirements are all outbound, and no inbound ports are opened.